# Troubleshooting a skill that you asked Claude to make

These entries concern a skill (written instructions that Claude opens when a job matches them) created by asking Claude in a chat. The running example is a skill triggered by the phrase "edit for clarity."

**Claude can't save the skill.**
Once you and Claude have agreed on the rules, the normal request, sent in that same chat, is: "Make a skill so that when I say 'edit for clarity' it follows those rules." If Claude can't save skills for you, ask it for a step-by-step guide.

**You don't know what the skill actually says.**
Ask to see it in the chat where it was made: "Show me a diagram of the skill where I can see the instructions written as markdown." Read the instructions, then tell Claude anything that would make them better.

**The test went well, but you ran it in the original chat.**
In that chat Claude can still see your earlier work and the list of rules, so the result does not isolate the skill. Start a new chat, where only the skill carries over, and test there.

**You opened a new chat, but memory is on.**
Turn memory off for that chat only, and do it before sending the first message. The Help Center explains how. You should be looking at an empty chat when you begin.

**You are unsure what to send as the test.**
Use a different example from the one the rules came from, together with the trigger phrase: "Here is a poorly written paragraph. Edit it for clarity." Follow that with the second paragraph.